Claude Managed Agents is built from four core pieces that fit together: agents, sessions, environments and vaults. A minimal program touches three of them in a fixed order and then reads output. The shortest end-to-end code path is written as agent -> environment -> session -> stream, meaning that the agent comes first, the environment second, the session third, and the stream last. Vaults count among the four core pieces but are not a step in that minimal path.